**429 errors while saving a batch of flagged messages**

An insurance-quoting startup uses Claude Models on Google Cloud (Anthropic managed). When Anthropic sends cases to investigate, a job downloads all the flagged messages at once with parallel workers. On a busy morning it fires 100 reads within one minute, and many fail with 429 errors.

The job has hit the rate limit of the Safety Cases API (beta). On Claude Models on Google Cloud (Anthropic managed) and on Claude Platform on AWS, an organization can send 40 message reads per minute. Any read beyond that returns a 429 error.

The limit belongs to the organization, so the workers share the same 40 reads. The developer can put all of them behind one throttle that stays at or below 40 per minute, which spreads 100 reads over about three minutes, and retry the rejected reads later. Flagged messages expire, so the job should still start as soon as a Safety Case arrives.